# Cheat sheet: reading Claude's reply on Amazon Bedrock in five clients

Every client for Amazon Bedrock's `bedrock-runtime` endpoint hands back Claude's reply in its own way. The entries below pair a request with the expression that reads the result. For models numbered 4.6 or lower, such as Claude Opus 4.6, API version `2026-10-21` isn't supported on Bedrock, so pin the Anthropic SDK you use today or install the last major version before that API version.

**PHP SDK.** The limit is `maxTokens`, and the text sits at `$message->content[0]->text`. The client comes from `Bedrock\Client::withCredentials`, whose named arguments are `accessKeyId`, `secretAccessKey`, `region` and `securityToken` (the AWS session token).

**Ruby SDK.** `Anthropic::BedrockClient.new` works with no arguments. The limit is `max_tokens`, and the text is `message.content.first.text`.

**Rust SDK.** `MessageCreateParams` and `MessageParam` come from `anthropic::types::messages`, and `message.text()` reads the reply. For models numbered 4.6 or lower, the client needs the default header `anthropic-version` set to `bedrock-2023-05-31`.

```rust
let params = MessageCreateParams::builder()
    .model(model)
    .max_tokens(256)
    .messages([MessageParam::user("Hello, world")])
    .build();
let message = client.messages().create(params).await?;
println!("{}", message.text());
```

**Boto3.** `invoke_model` accepts a string made by `json.dumps(...)`, and you decode the reply yourself:

```python
response_body = json.loads(response.get("body").read())
print(response_body.get("content"))
```

**Python SDK with a beta.** A request for compaction on demand, the beta that summarizes a multi-turn conversation, returns an object with `stop_reason`. Here `conversation` is your list of user and assistant messages.

```python
client = AnthropicBedrock(aws_region="us-west-2")
response = client.beta.messages.create(
    model="global.anthropic.claude-opus-4-6-v1",
    max_tokens=16000,
    betas=["compact-2026-09-04"],
    messages=conversation,
    compaction={"type": "summarize"},
)
print(response.stop_reason)
```